A product manager without legal training helps look after his team's patents. He asks why marking a fee as paid requires a confirmation when his weekly deadline check runs without one. Both tasks belong to the portfolio skill in the ip-legal plugin of Anthropic's claude-for-legal repository.

The difference is the consequential-action gate in `/ip-legal:portfolio --update`, which asks a non-lawyer whether a filing was confirmed with whoever made it or with the registry. The skill tells Claude not to set a deadline's `status` to `filed` past this gate without an explicit yes. `filed` means the action was completed this cycle, and if that record is wrong the asset can still lapse.

Three activities don't require the gate: status refresh, report generation, and surfacing upcoming deadlines. He can run `/ip-legal:portfolio --report` freely.